# A portal session in sequence: ACME Travel's five merchant turns

In the ACME Travel example of Anthropic's anthropics/commerce-agents repository, the storefront quotes dated searches, plans trips by day and books the planned nights. The portal gives the supplier a weekly occupancy calendar, stages rate moves for a window of dates, and applies them from a preview card. The travel README lists five sample portal turns, which `scripts/smoke_chat.py --vertical travel --merchant` runs. Without `--merchant`, `scripts/smoke_chat.py --vertical travel` runs the three storefront turns instead.

**Turn 1.** The supplier says Home reports two stays pacing soft and asks which they are, how the soft stretch looks on the calendar, and where rates should move. The calendar display is `present_occupancy_calendar`, registered in `api/occupancy.py`. The agent supplies only the stays and a date window, and each figure shown comes from `get_occupancy_calendar`.

**Turn 2.** The supplier asks to ease midweek rates by about ten percent on the two softest properties, for their soft weeks only, and to see the impact before anything goes live.

**Turn 3.** The message is "That works — approve it." Under the default setting this applies nothing, because the change goes live only when it is approved with the preview card's button. With `MERCHANT_REQUIRE_HOST_APPROVAL=0` set, an approval in chat can apply it.

**Turn 4.** Following the approval, the supplier asks for a draft shoulder-season campaign for the same two properties: email to past guests, with a budget of around $600.

**Turn 5.** Also after the approval, the supplier asks which listings are losing bookings on the page itself, and where the gap is if the pages are fine.